`skills/oauth/references/classic-scopes.md` is a reference file in the Zoom plugin, which lives at `partner-built/zoom-plugin` in Anthropic's knowledge-work-plugins GitHub repository. It lists Zoom's classic OAuth scopes, the named permissions a Zoom app can request, grouped by category such as Account, Billing and Calendar. Each scope appears with a short description and a list headed "Associated APIs". The file credits its content to Zoom's documentation at https://developers.zoom.us/docs/integrations/oauth-scopes/.